**Q: Is it right that Claude became the most-used AI tool at World Wide Technology? How many users?**

Yes. Anthropic's case study on World Wide Technology (WWT) reports that Claude usage climbed from a couple hundred people in the first month to about 9,000 a month, which is more than any other AI tool at the company. Those employees also built more than 200 custom skills. WWT began using Claude in February 2026 with its engineers, and in April a workforce AI summit gave every employee Claude Cowork, Claude Code and Claude's premium models.